An administrator who reads the Activity Feed after adding or editing a Claude Tag domain entry sees the entry's new state, not a list of differences. That after-the-change description arrives in `ccr_agent_proxy_rule_created` when the entry is added and in `ccr_agent_proxy_rule_updated` when it changes. The feed records these events only while the Compliance API is on for the organization. The Claude Tag API, one of the two places to make such changes besides claude.ai, is a beta feature limited to Claude Enterprise organizations.